Higher scores at a lower cost per task is what Anthropic measured on two benchmarks when it compared Sonnet 4.6 consulting Opus 4.6 against Sonnet 4.6 working solo. The conditions were medium effort for Sonnet 4.6 and no thinking in any run. Anthropic published the finding on April 9, 2026 in support of the Claude Platform's advisor tool, which lets an executor model ask an advisor model for guidance. The two benchmarks were BrowseComp and Terminal-Bench 2.0.